**Limit shows in Settings, but no warning above the message box**

*So here's a funny one. One of my colleagues is at 92% of the 5-hour limit our LLM gateway reports to Claude Desktop. Settings > Usage shows it fine, but she never got the near-limit notice. What did we miss?*

Check `resets_at` in the entry your gateway returns from `GET /api/oauth/usage`. It holds the reset moment as an ISO 8601 time, and it has to lie in the future. If it's absent or already past, Claude Desktop still lists the limit on the usage page but gives the user no notice.

```json
{"kind": "session", "percent": 92, "resets_at": "2027-01-05T15:00:00Z"}
```

Also confirm her version: with single sign-on, a credential helper, or sign-in that your gateway runs itself, the notice needs Claude Desktop 19.56994.0 or later.